Before approving a budget line, a finance director wants to know whether engineers at a real company kept using an AI coding tool and how much time it gave back.

Money Forward, one of Japan's largest cloud-based financial software companies, has published figures through Anthropic's Claude Code case study. More than 80% of its engineers had adopted Claude Code, and over 70% used it daily. The code acceptance rate exceeded 90%, which the case study reads as engineers trusting the output enough to integrate it without extensive review.

On time, engineers reported saving on average 7 hours per week each. The director should note where that number comes from: an internal survey of early adopters at Money Forward. It is self-reported by that group, so it belongs in her memo with that condition attached.